A legal review Project in Claude is built from two deliverables that Claude can draft itself. First upload the firm's playbook, standard template and list of unacceptable terms. Then request a review standards guide, a reference document that captures the firm's voice, tone and structure and goes into Project knowledge. Also request project instructions, text for the Project's custom instructions field that tells Claude to reference the guide and apply the firm's approach.